A professor preparing a lab retreat wants a short list of rules of thumb for deciding what to work on. The Intuition Pumps skill in Anthropic's bio-research plugin, which guides scientists through research ideation, lists seven key principles. Reversal of Polarity means meeting ideas with skepticism. Comparison Shopping means developing several ideas in parallel. Fix One Parameter at a Time concerns using constraints without overdoing them. Think in Ensembles treats the choice as a family of possible projects. Balance Logic and Technology recognizes both new tools and clever use of existing ones. Systematic Over One-Off favors high-throughput and systematic approaches, which often reveal more. Dynamic Over Static asks how to capture process instead of a snapshot. The seven could serve as discussion headings for her group.